Claude Haiku 5.5 is priced from $0.10 per million input tokens and $0.50 per million output tokens. It has a 1M-token context window and a max output of 128K tokens on the synchronous Messages API. The model uses adaptive thinking, deciding how much to think as steered by the effort parameter, which defaults to `medium` on the Claude API. Its reliable knowledge cutoff is June 2026.